**Doesn't a session keep its own tag wherever it goes? I thought a chat tag followed the chat into a project.**

Not for reporting purposes when the project lacks a value. In the beta Usage and Cost Analytics API, `tags.claude_apps` holds chat and session tag values, and usage in a project that had no value for the tag is reported as `null`. This holds even if the chat or session had a value before it moved into that project. Suppose a session is tagged `ops` and then moves into a project with no value for the same tag. Usage that occurs inside the project lands in the `null` rows, not under `ops`. Those rows are expected, even when the tag is required.